**I read that the Jaz Accounting extension has hundreds of operations but keeps most of them out of context until they're needed. True?**

Yes, that matches its Claude marketplace listing. The listing says all 358 operations of Jaz Accounting are reachable, but the extension does not load them all at once. It lists 3 meta-tools instead, and it loads the operations you need on demand. By the listing's own figures, this costs about 600 tokens of context instead of 78KB. The two numbers use different units, tokens for the first and kilobytes for the second, and the 600 is approximate. On-demand loading changes when an operation is loaded, and every one of the 358 remains available.